Fatima writes the client program for a freight broker's Claude agent. The program runs the company's own quoting tool, and she is unsure whether her code has to work out which calls are permitted or whether it will be told.

It will be told. In the Anthropic Terraform provider's `anthropic_beta_bedrock_agent` resource (a Managed Agents agent on Amazon Bedrock), `tools.custom.permission_policy` is evaluated by the server for each call. The decision appears in `evaluated_permission` on the call's `agent.custom_tool_use` event, so her client reads it there every time.

The policy's optional nested attributes are `always_allow`, `always_ask` and `auto`, and it defaults to `always_allow`. To depart from that default, Fatima sets it explicitly:

```terraform
tools = [{
  custom = {
    name              = "quote_shipment"
    permission_policy = { always_ask = {} }
  }
}]
```